A depreciation and amortization (D&A) line reading `=E29*$E$34` when it should use `$E$21`, or a capital expenditure (CapEx) line reading `=E29*$E$41` when it should use `$E$22`, is a symptom of building a spreadsheet in the wrong order. Headers added after the formulas move the rows, so the free cash flow section picks up the wrong assumptions and #REF! errors appear. Settling the row layout before writing any formula prevents it. Both the diagnosis and the fix come from the dcf-model skill, Anthropic's discounted cash flow skill in the anthropics/financial-services repository.